**Q: Is it safe to assume that once Claude starts sending progress updates, the response will always run to a normal finish?**

It isn't. A Claude API response can stop early, and handling such responses is a documented part of working with progress updates, the blocks that supporting models write as part of the thinking feature. Code that only covers the case where everything completes is missing a path that Anthropic addresses explicitly.

Add an early-stop branch to whatever consumes the updates, and base it on the guidance in the progress updates reference. That reference also covers which models write progress updates, where the blocks sit, and how they stream. Include a response that ends early among your test cases alongside the ones that complete.